**Asking Claude for a company's core financial metrics**

To assess how a public company performs operationally and how much cash it generates, an analyst needs a run of fundamentals. A request to Claude can spell out three things: which figures to fetch, over what period, and from which integration. For Microsoft, that might mean revenue, operating margins and free cash flow across the last 12 quarters, plus revenue broken down by segment for those same quarters. The integration to name is Daloopa, which covers SEC filings and fundamentals. It must be enabled first, and the provider may require its own subscription or API key.